# Anatomy of a `document` Block That Points to an Uploaded File

A Claude Messages API request can include a PDF or text document without carrying the file itself. The document is uploaded beforehand through the Files API, and the request names it by ID, so many calls can share one upload. In this TypeScript example, `client` is an `Anthropic` client and `uploaded` is the object that `client.files.upload` returned.

```typescript
const response = await client.messages.create({
  model: "claude-opus-5-6",
  max_tokens: 16000,
  messages: [
    {
      role: "user",
      content: [
        { type: "text", text: "List the risks that this study identifies." },
        {
          type: "document",
          source: { type: "file", file_id: uploaded.id },
          title: "Bridge Feasibility Study",
          citations: { enabled: true },
        },
      ],
    },
  ],
});

for (const block of response.content) {
  if (block.type === "text") console.log(block.text);
}
```

The user message holds two content blocks. The text block carries the prompt, and the document block supplies the material. The second block has four parts:

- **`type: "document"`** marks the block as a PDF or text document.
- **`source`** says where the content comes from. Its own `type` is `"file"`, and `file_id` holds the uploaded file's `id`.
- **`title`** gives the document a name, here "Bridge Feasibility Study".
- **`citations: { enabled: true }`** switches on citations for this document.

Two `type` fields appear at different levels and are easy to swap: `"document"` belongs on the block, and `"file"` belongs inside `source`.

The billing boundary sits at this request. Uploading the study was free, as listing and deleting files are, but the content that the message uses is charged as input tokens.